**I'm on WSL and fairly new to Claude Code. I disabled the mounted drive check and allowed `rm`. Could Claude now wipe `/mnt` or my whole project folder without asking?**

Not in Manual mode. Setting `CLAUDE_CODE_DISABLE_MOUNTED_DRIVE_RM_PROMPT=1` stops only the prompt for listed mounted drive paths. Claude Code separately guards critical paths, locations whose removal gets special handling, and both `/mnt` itself and your working directory itself remain on that list.

So in Manual mode (config value `default`), even with an allow rule for `rm`, running `rm -rf` against either one brings up a permission prompt. If you really do want the deletion, approve that prompt and the `rm` runs.